**Devices versus drugs and biologics in the clinical-trial-protocol skill's research checks**

The research step of Anthropic's clinical-trial-protocol skill (healthcare plugin, anthropics/healthcare repository) has one quality checklist specific to medical devices and another specific to drugs and biologics. The table sets them side by side.

| Topic | Devices | Drugs and biologics |
|---|---|---|
| Classification | Class I, II or III, plus the product code | OTC or Rx, controlled schedule, new chemical entity (NCE) status |
| Regulatory pathway | 510(k), De Novo, PMA or Exempt | NDA, ANDA, 505(b)(2) or BLA |
| Precedent | 3-5 predicates for a 510(k), or De Novo/PMA precedents | The reference drug |
| Trial-stage requirements | IDE risk determination (SR/NSR) with rationale | IND requirements and clinical hold risks |
| Clinical data | Requirements understood | Requirements for the chosen pathway |
| Further items | Special Controls if Class II | CFR references; ICH E6, E9 and E10; pediatric and geriatric needs; manufacturing/CMC considerations for biologics |

IDE stands for investigational device exemption, IND for investigational new drug application, and SR/NSR for significant or nonsignificant risk.

The skill's notes for Claude name a different deciding factor for each column. For a device, classification determines the pathway and the requirements, and predicate devices are described as critical. For a drug or biologic, the notes say "Pathway determines everything".

Trial authorization shows a key difference. A device study is assessed as SR or NSR, whereas the skill states that an IND is required for all drugs and biologics, with no NSR exemption. Its notes add that NCE status affects exclusivity and data requirements, and that ICH guidelines are mandatory for protocol design.